Marcus, an IT lead at an engineering firm, is an Owner of the company's Claude organization. Staff forward him a Slack reply saying that an admin can turn the assistant back on, so he opens admin settings and finds that the switch won't move. Hovering over it shows:

> Your organization's policy doesn't allow changing this setting.

The control is **Enable Claude Tag in Slack**, the switch for Claude Tag, which lets people mention Claude in Slack. The hover text means that a compliance configuration on the Claude organization is blocking Claude Tag. An Owner can't turn the switch on in that case, even though Claude's reply says an admin can. The "Plan and organization requirements" section of the healthcare organizations page lists the configurations under which Claude Tag isn't available. Marcus's next step is to check which Claude organization the Slack workspace is paired to.